**Q: The cold-start-interview skill in the corporate-legal plugin is a one-time thing you run right after installing, correct?**

No, a fresh install is only one of its intended uses. The skill, which is the setup interview for the corporate-legal plugin in Anthropic's claude-for-legal GitHub repository, is also meant to be run when the plugin's CLAUDE.md config file still has `[PLACEHOLDER]` markers, which are template slots that were never filled in. Its description further lists starting a new deal, re-checking integrations, and refreshing a module as occasions to use it. A module here is one of the practice areas that the plugin covers: M&A, Board & Secretary, Public Company, or Entity Management.